One support-desk product uses Claude for two jobs: routing tickets to a queue and drafting replies to customers. Its developer built a single test file with a validator that rejects any row lacking a known right answer. The routing rows pass easily, but nobody can write the one true reply to an angry customer.

The validator assumes too much. In an eval for a Claude-powered application, meaning a set of inputs, a way to run the app on them and a way to grade each output, most cases carry an `expected` field alongside the input. That field isn't always a ground-truth answer, and its shape follows from the grading method.

The developer should choose each job's grader first. Routing suits a programmatic check, so `expected` holds the queue label. Replies are free-form prose that needs a model judge, so `expected` holds what that judge works from, such as a baseline reply.